A team lead maintaining an adoption report wants a "last active" column for Claude sessions. She has seen start times shift as old data expires, so she has been caching her own last-seen time out of distrust.

The `updated_at` field on a local session in the Claude Compliance API gives her this value. It is the RFC 3339 UTC timestamp of the session's last retained inference call, and it is always at or after `created_at`. Retention removes only the oldest calls, so aging out changes `created_at` but leaves `updated_at` alone until the entire session has aged out. At that point, `GET /v1/compliance/apps/sessions/local/{local_session_id}` returns 404.

Two cases make it a lower bound. The list endpoint can briefly lag for a session that is still active, and a session with `truncated` set to true (over 100,000 calls) may have later activity than shown.